**Q: Which leaders need to back an AI program at a life sciences company, according to Anthropic?**

Anthropic's Enterprise AI Transformation Guide for Life Sciences says stakeholder alignment means securing support from these groups, among others:

- **Executive leadership** (CEO, CFO, COO) controls resources and sets strategic priorities.
- **Scientific leadership** (CSO, VP of R&D, Head of Computational Biology) understands research realities and influences scientific teams.
- **Clinical and regulatory leadership** (VP of Clinical Operations, Head of Regulatory Affairs, Head of Clinical Data Management) owns the path to submission.
- **IT leadership** (CIO, CISO) manages technical infrastructure and security.
- **Compliance and quality teams** ensure Good Practice (GxP) and regulatory adherence.

The coalition in the guide also includes bench scientists, bioinformaticians and regulatory specialists.